Copy Any Design, WeInc's website-building plugin for Claude, copies only the design of another site, according to WeInc. The company states that the other site's words, photos, logos, names, sign-in or payment forms and tracking code are never taken. It also says that every page is checked before it is saved.